**Q: Two sister companies, both on Claude Enterprise. One screens claude.ai uploads with its security server, and the other, on a HIPAA-ready plan, can't. Misconfiguration?**

The plan explains it. The upload screening that you describe is file checks, a part of Inference hooks that sends an uploaded file's details to the organization's AI security server for an allow or deny decision. File checks are in beta for Claude Enterprise organizations, and being on Enterprise doesn't guarantee access. Some organizations can't use them, and those on a HIPAA-ready Enterprise plan are among them. That plan is one example of an exclusion, so another Enterprise organization could also find file checks unavailable.